A bakery owner once used a helper who "cleaned up" timecards without telling her, and a baker came up short on his check. Now she wants to know whether Claude would do the same with odd-looking hours.

Under the payroll-prep skill in Anthropic's small-business plugin, it is not supposed to. The skill flags every anomaly it finds: missed punches, overtime spikes, rate changes, hires and terminations in the middle of a pay period, and hours off the schedule. Its rule is that anomalies are always raised and never quietly corrected. A missed punch has a real answer that only the employee and the owner know, and a plausible guess turns into a wrong paycheck that looks correct on the report.

Once she runs payroll, the journal for that run posts to the ledger or goes to her bookkeeper.